**Q: Our scanner labels its hits with internal rule codes. For Inference hooks denials, can I just pass the code through as the reason and call it done?**

Better to translate it into an instruction. The `deny_reason` your AI security server returns with a deny verdict is shown to the end user whose request was blocked, and a code that only your security team can interpret gives that person nothing to act on. Tell them what to change, such as which kind of content to remove. For example, "Remove the pasted password and send your message again" is a usable reason. Fit the wording within 500 characters, since longer text is truncated. This guidance applies to Inference hooks, which are available only to Claude Enterprise organizations.